SEP-2577, the Model Context Protocol (MCP) proposal created 2026-04-14 and now Final, tells new implementations that they SHOULD NOT add support for the deprecated Roots, Sampling or Logging features. It allows one exception: adding support is acceptable when it is needed for backward compatibility with existing counterparts, meaning the clients or servers on the other side of the connection.